A support specialist is writing a help article for customers who use her company's bundle of skills in Claude Code, and she needs to print the exact label under which each skill shows up. She knows the bundle's name and each skill's name but not how they combine.

The bundle is a skill-bundle plugin, meaning that its marketplace entry declares skills directly through `"strict": false` and a `skills` array because the repository holding them has no `.claude-plugin/plugin.json` manifest. The README of anthropics/claude-plugins-official states how Claude Code registers each declared skill:

```
<plugin-name>:<skill-name>
```

The plugin's name comes first, then a colon, then the skill's name. With a plugin called `example-bundle`, the name used in the README's template entry, a skill named `skill-a` would be registered as `example-bundle:skill-a`. Her article should give each skill in that two-part form.